**Can a headless Claude Code run get messages from my other sessions?**

*I have a long `claude -p` job going. Can the Claude in my other terminal even see it, or is messaging only for interactive sessions?*

It can see it. With cross-session messaging, the Claude Code feature that lets Claude send text from one of your sessions to another, a non-interactive `claude -p` session binds an inbox socket the same way an interactive session does. That socket is where other sessions on the machine deliver messages, so a long-running `-p` worker receives them and shows up in the agent listing.

Bare mode is the exception. When you start a session in bare mode, Claude Code binds no socket for it, which means it can't receive messages and is missing from the agent list.